The contributing guide of a Model Context Protocol (MCP) SDK or tool repository is the first thing to read before working on it, since each repository sets its own rules. Some of them close pull requests that have no assigned issue. If the guide requires assignment, the contributor asks to be assigned to the issue. Where a repository has no guide at all, the place to ask is that repository's channel, for example `#python-sdk-dev`.